Each time Samir publishes a new version of his Claude Code plugin, users have to reinstall its Node packages, because he installs them inside the plugin's own folder and that path changes on update.

`${CLAUDE_PLUGIN_DATA}` is the place for them. It resolves to `~/.claude/plugins/data/<id>/`, is created the first time it is referenced, and is kept across plugin updates. It suits installed dependencies such as `node_modules`, generated code, and caches. The `<id>` part is the plugin identifier with every character other than a letter, digit, `_`, or `-` replaced by `-`.

The directory isn't permanent. By default, Claude Code deletes it when the plugin's only remaining installation is uninstalled. It is kept in certain cases, one being an uninstall with `--keep-data`, so Samir mentions that flag to users who want to preserve their cache.